To keep an agent connected to GitHub and Slack, a developer at an online-course company drafts a small cron job that would renew tokens, plus a lookup table pairing each token with its server.

Claude Managed Agents makes both pieces unnecessary. Credentials for MCP servers live in a vault, the platform's credential store. The developer either uses an existing vault or makes one with the SDK method `vaults.create()`, then calls `vaults.credentials.create()` once for each MCP server that the agent declares. Here that means two calls, one for GitHub and one for Slack.

MCP credentials are matched to servers by URL, which does the lookup table's job, and they refresh automatically, which does the cron job's. The time to collect them is session setup, after the agent config is settled. Credentials are write-only once stored.